**Q: If I compact my conversation and the cache gets rebuilt, does Claude Code's status line count that as a cache miss? What qualifies as a miss anyway?**

It doesn't. Rebuilds that follow a compaction or a clearing of old tool results are tallied in `prompt_cache.expected_rebuilds`.

`prompt_cache.misses` counts requests that re-processed content the cache already held. A request qualifies when the re-processed amount is more than 5% and at least 2,000 tokens of what it could have read from cache, and no compaction or tool-result clearing accounts for the shortfall in cache reads. Both thresholds must be met. These fields belong to the `prompt_cache` object, which requires Claude Code v2.1.251 or later.